Two exits exist in the client loop that tracks dynamic workflow runs (agent-started runs for work with many pieces) in a Claude Managed Agents (beta) session. The first is conditional and means the work is complete. The second applies even when run IDs remain in the client's open set, and its trigger is the `session.status_terminated` event. Python code shows the contrast, with `open_runs` holding the IDs of unended runs:

```python
for event in stream:
    match event.type:
        case "session.status_idle":
            if not open_runs and event.stop_reason.type == "end_turn":
                break
        case "session.status_terminated":
            break
```